**A common misreading: `null` paths in an access review**

An engineer exports every credential in a Claude Tag Bundle through the Claude Tag API (beta, Claude Enterprise organizations only) and finds a row with these values:

```json
{
  "read_only": true,
  "path_prefixes": null
}
```

She records two conclusions: the credential applies to every path, and Claude can't write anything with it. The response supports neither.

On paths, the value that matches every path is an empty `path_prefixes` list. A `null` on a read-only credential is a different thing: the API never reveals which paths such a credential matches, so the field is always `null`. The real paths have to be looked up in claude.ai. Depending on the SDK, the missing value appears as `None` (Python, Rust), `nil` (Ruby, Go) or `Optional.empty()` (Java), and the field is spelled `pathPrefixes` in Java and PHP and `PathPrefixes` in C# and Go.

On writes, `read_only` tells her what this API is able to change about the credential. Claude's own abilities with the credential are a separate matter that the flag doesn't describe.

One cause of the flag matters for a review like hers. A credential becomes read-only when it carries a setting that the API has no field for, such as a restriction on HTTP methods, a different port, or extra JWT claims. She should therefore review these rows in claude.ai. To filter them in code, she tests `read_only`, which Java and PHP call `readOnly` and C# and Go call `ReadOnly`.